"Suspect the test slice before the harness" is a working rule for measuring preserved thinking, the Claude API check that ties each replayed `thinking` block to the conversation that produced it. The slice is the captured traffic being replayed, and the harness is the code that assembles requests. When results show no breaks, doubt the captured traffic first. The number to read before any other, on every run and not just the first, is how many thinking blocks were actually replayed.